**Q: I'm new to the Investment Banking plugin. What do I have to say for the cim-builder skill to kick in, and when is it the right tool?**

The cim-builder skill, from the Investment Banking plugin in Anthropic's anthropics/financial-services repository, lists six trigger phrases: "CIM", "confidential information memorandum", "offering memorandum", "info memo", "draft CIM" and "sell-side materials". CIM is short for Confidential Information Memorandum, the document that presents a company to prospective buyers. The skill is meant for three situations: preparing sell-side materials, drafting a CIM, or organizing company data for a sale process. A request phrased as "offering memorandum" or "info memo" therefore matches the skill just as "draft CIM" does.